A mobile app developer splits his day between the command line and his code editor. He wants to add a colleague's bundle of customizations to his coding assistant, and he would like to know where to install it and whether it will function in both places. In Claude Code, such bundles are plugins: collections of slash commands, agents, MCP servers, and hooks. Installation happens directly within Claude Code through one command:

```
/plugin
```

Anthropic said at the October 9, 2025 public beta launch that plugins installed with `/plugin` work across the terminal and VS Code. Both of his working environments are therefore covered, provided the editor he uses is VS Code.